**Telling a Zoom Meeting SDK app which meeting to use**

When a Zoom Meeting SDK app joins or starts a meeting, a setting identifies which meeting that is. Three places supply the value: the Meetings API, the Zoom web portal and the Zoom meeting invite. In the meeting-sdk skill of the partner-built Zoom plugin for Claude (GitHub repository anthropics/knowledge-work-plugins), this setting is required per flow and uses the standard `.env` key `ZOOM_MEETING_NUMBER`.